**The Notion connector for Claude**

The Notion connector is an entry in the Claude marketplace that links a Notion workspace to Claude. Its listing sums up the purpose in one line: "Connect your Notion workspace to search, update, and power workflows across tools." According to the listing, an agent connected to Notion works from the same context as the team and as other agents. It can search the workspace, create and update pages, and save its work back to Notion.

The listing names four key features. The first is finding answers in the workspace. The connector searches pages and databases, so that an answer is grounded in what the team knows.

A second feature turns chats into docs. Research, plans, specs, and notes can be saved as Notion pages, where teammates are able to review and edit them.

Project work is the third feature, which the listing calls keeping projects moving. From chat, a user can create tasks, update statuses, and add notes to Notion databases.

The fourth feature carries the heading "Share one brain across agents." Memories and skills are stored in Notion, and the listing says this is so that a user's agents follow that user's preferences and ways of working.

Together, the features move information in both directions. Search brings the team's knowledge out of Notion and into the conversation, while saved pages, tasks, status changes, notes, memories, and skills are written or kept in Notion.